Where code is worked on depends on the kind of session: isolated virtual machines host cloud sessions, whereas a local session stays on the user's own machine and calls the model API directly. These are the two session types Anthropic describes for Claude Code. For the Claude Code for Enterprise offering, Anthropic also states three certifications (SOC 2 Type II, ISO 27001 and ISO 42001) and encryption in transit and at rest.